**How large a host must be for multiple self-hosted Claude Code runners**

Suppose one host carries three runner containers for a Claude Code self-hosted environment (public beta, Team and Enterprise plans), each allowed two sessions. Six sessions can run, since no runner counts another runner's sessions. At the starting values of 4 GiB, a 2 CPU request and a 4 CPU limit per session, the host needs 24 GiB plus the memory its own processes use, and 12 CPUs, or 24 CPUs for all six to burst simultaneously. The six is the total of every runner's `--capacity` value.